The skill-creator skill, part of the financial-analysis vertical plugin in Anthropic's GitHub repository anthropics/financial-services, is a guide for building skills, which are self-contained packages that give Claude specialized knowledge, workflows and tools. Every skill has a required SKILL.md file made of YAML frontmatter followed by a Markdown body. For the body, skill-creator's direction is: "Write instructions for using the skill and its bundled resources." Bundled resources are the optional files a skill keeps in its `scripts/`, `references/` and `assets/` directories.